Whether a team works in Excel or Google Sheets, the workbook it receives has the same structure, documented in `references/excel-output.md` and `references/gsheets-output.md`. The tooling differs by format. An Excel file comes from Claude in Excel (Office agent) when that is available and from `openpyxl` otherwise. A Google Sheet is built through a Sheets MCP if one is available, through the Sheets API via ADC, or by CSV import as the fallback. These routes are specified by the `/tabular-review` skill of the corporate-legal plugin (anthropics/claude-for-legal).